A fitness-coaching app on Claude Haiku 5.5 has a weekly eval score on its dashboard, and the developer wonders whether it can serve as the "before" number for fixing lost reasoning.

It often can. Claude Haiku 5.5 has preserved thinking, so the API checks that a replayed `thinking` block still matches the system prompt, tools and messages that preceded it. The three-arm protocol validates fixes for mismatches against a project's eval. Its Arm 1 is the harness (the request-building code) as it stands today, and it reuses the eval's existing score with no new run.

One condition applies: the score is a clean baseline only if those earlier runs got no 400 errors from this prefix check. So the developer searches the logs of the runs behind the dashboard number. If any coaching conversation received such a 400, that score should not be presented as a clean baseline.